An agent built by a single person can turn into a teammate shared by a whole team on monday.com, where any colleague can mention it and give it work. This works by letting Claude Managed Agents join the monday platform. monday.com's name for the capability, as reported by claude.com in August 2026, is Bring Your Own Agent, abbreviated BYOA.